Scheduling a set of book-length drafts from Claude Opus 5.5 calls for a time budget. Each 300,000-token reply produced with extended output (beta) may need more than an hour. The limit to plan against is the 24-hour processing window of the Message Batches API. Many batches finish sooner, but timing varies with how large the batch is, how busy the system is and how many requests you send, and expiry before completion remains possible.